Your tool function may produce a plain string, but a Claude Managed Agents session receives that output wrapped in a text block inside an array. For a custom tool (one run by the client) whose output is "All 42 tests passed.", the TypeScript client builds the event below and sends it with `client.beta.sessions.events.send`:

```typescript
{
  type: "user.custom_tool_result",
  custom_tool_use_id: "sevt_abc123",
  content: [{ type: "text", text: "All 42 tests passed." }],
}
```

The string goes in the block's `text` property. The array of blocks is the `content` field of the `user.custom_tool_result` event.